**A mod's tree above the question dialog in Claude Code**

The tree that a mod draws above the question dialog got more room in Claude Code 2.1.301, released October 15, 2026. In VS Code and in the desktop and mobile apps, it became able to hold Markdown and up to 48 rows. The terminal was left as it was, with 12 plain rows.